A database administrator at a logistics company, Ingrid, is asked to let Claude answer shipment questions from the team's channels. Her Snowflake account holds dozens of databases, and only the shipments data is relevant. A colleague suggests reusing an analyst's login to save time.

For the Claude Tag Snowflake connector, the preparation is a new account in Snowflake rather than a borrowed one, because Claude connects with its own credential, not a person's. Ingrid creates a dedicated Snowflake user for the agent and gives it a read-only role scoped to the databases and schemas that Claude should query, in her case the ones holding shipment records.

With that user in place, she generates a programmatic access token for it in Snowsight, Snowflake's web interface, and that token becomes the credential entered when the connector is added in Claude Tag.